**New to this. How much text can Claude Opus 4.5 take in, and how long can its reply be? Someone told me Claude handles a million tokens.**

The million-token figure belongs to newer models. Claude Opus 4.5 has a context window of 200K tokens, roughly 150k words, and its maximum output is 64K tokens. Tokens are the units in which Claude models count text. The current lineup, made up of Claude Fable 5.2, Claude Opus 5.6, Claude Sonnet 5.6 and Claude Haiku 5.5, has 1M tokens of context and a 128K max output. Those output figures are the limits on the synchronous Messages API. Moving from Claude Opus 4.5 to Claude Opus 5.6 therefore gives you five times the context in tokens and twice the output limit.